**Help desk log: five tickets closed as expected behavior in Claude Code and Claude Tag**

**Ticket 1: "My new spend limit disappeared."** The admin typed a figure on the spend limits page of Claude Tag (Claude in Slack) and clicked elsewhere. The Claude Code 2.1.292 release (October 6, 2026) changed the organization-wide and default spend limit boxes so that only Save or Enter stores the value.

**Ticket 2: "Claude quit responding in our channel."** We asked the user to post `@Claude !status`. The 2.1.292 release improved that command to report when Claude has stopped reading a channel's untagged messages and why, and to say that an @-mention resumes reading.

**Ticket 3: "One routine run asked for approval and another did not."** The quiet run published a new artifact visible only to the user, which 2.1.292 allowed for scheduled and Run now routine runs with no approval step. The other artifact requested a connector, and artifacts that request connectors or other access still ask.

**Ticket 4: "My cloud session cannot reach Chrome."** The user belongs to two organizations. Claude Code 2.1.293 (October 7, 2026) changed the Claude in Chrome message for that situation: it says the extension has to be signed in to the same organization and describes how to switch.

**Ticket 5: "My claude.ai skill did not sync within 10 minutes."** No session was in use at the time. For that idle state, 2.1.293 lengthened the interval between checks from 10 minutes to roughly 40.